**The `.mobileconfig` export in Setup**

The `.mobileconfig` export in Claude Desktop's Setup became a machine (computer-level) profile in v6.6395.0 (2026-11-17), a change for third-party deployments. On a Mac that has a machine profile, Claude ignores a user-level profile. A connection that was set only at user level therefore stops working, and Claude usually opens the claude.ai sign-in page. Move the connection to the machine profile first.